**I'm new to Claude Managed Agents. Is an "environment" a running container that I have to start, scale and shut down myself?**

No. In Claude Managed Agents, an environment is a reusable configuration template that describes how containers get spun up in Anthropic's infrastructure. It is the recipe, and sessions refer to it by ID. Anthropic takes care of scaling, container lifecycle and work orchestration, so none of that falls to you for these cloud containers.

Your decision is how many templates to keep. One reasonable split is by use case: an environment for data visualization and another for web development, each with its own set of packages.